**Decision Guide: Three Symptoms in a Zoom Meeting SDK Web Client View App**

The partner-built Zoom plugin in Anthropic's knowledge-work-plugins GitHub repository includes a RUNBOOK.md named "Meeting SDK Web Client View 5-Minute Preflight Runbook". It is intended for use before deep debugging begins. One part of it is a fast decision tree that links three symptoms to the places worth checking.

**Are you getting a 401 or a signature error?**
The runbook names three suspects. The claims in the signature that your backend generates may be at fault. There may be time skew, meaning a discrepancy between clocks. The app credentials may also be mismatched.

**Does the UI load while the join fails?**
Turn to what the app passes when it joins. For this symptom the decision tree lists a wrong role, a wrong ZAK (the credential used in host start flows when one is needed), a wrong password field, or invalid meeting data.

**Do events behave randomly?**
Inspect the listeners, the functions registered to react to SDK events. The runbook gives two causes that run in opposite directions. Listeners may have been attached multiple times, or they may have been detached too early.

Each branch sends you to a different part of the integration. Signature errors lead to the backend signature and the app credentials, a failed join behind a loaded UI leads to role and meeting details, and erratic events lead to the code that attaches and removes listeners.